**Decision guide: which system supplies a number?**

When a business has several tools connected, the report-builder skill in Anthropic's small-business plugin tells Claude which one to use. These questions follow its rules.

**Is it an accounting figure?** Use the ledger, since most small-business reports resolve to it. It may be MYOB, NetSuite, QuickBooks, Xero or Zoho Books. The skill treats the five as peers and uses whichever is connected, with amounts shown in the business's currency code.

**Is it about the sales pipeline or contacts?** Use HubSpot. CRM deals search gives deal counts by stage. Deals with close dates and outcomes give win rate and cycle time. Multiplying deal value by stage probability gives weighted pipeline. Contacts with a create date and source property give new contacts and lead sources, and deals grouped by owner give deal owner performance.

**Does the report combine CRM and accounting data?** Take revenue from the books every time, because CRM deal values are forecasts. The report should say where each number came from.

**Is it about payments?** Match the question to the processor. Disputes and transaction detail point to PayPal, and refunds and subscription revenue point to Stripe. Both cover settlements and fees. In-person sales, per-location splits and tips point to Square.

**Could one sale be recorded in two systems?** A Shopify order settled through Stripe shows up in both, so it can be counted twice. Choose a single revenue source for the report, name it in the summary, and limit the other system to fees and timing.